**Q: Does Funnel's Claude plugin have anything for performance reports or saturation curves? I'd like the exact tool names.**

It lists tools for both. In the Claude marketplace listing for Funnel, a cross-channel marketing analytics plugin, four measurement tools are named for accounts, performance and saturation:

- `measurement_list_accounts_and_partitions`
- `measurement_get_performance_report`
- `measurement_list_performance_channels_and_sources`
- `measurement_get_source_saturation_curve`

The second name is the one that refers to a performance report, and the last refers to a source's saturation curve. The other two are `list` tools, one named for accounts and partitions and one for performance channels and sources. These four are part of the 13 Funnel tools that start with `measurement_`, a group that also includes forecasting and media plan tools.